A developer of an interview-practice coach is tired of sending the full history with each new answer. He wants a way to stop, and he expects that once he does, the bill will drop and he can delete his caching code.

Message threads, in beta on Claude Platform, stop the resending of the conversation while a thread lasts. The benefit is lower time to first token, the wait before the reply starts. Cost does not go down, because the model still reads the whole conversation.

For that reason the caching code stays: keep `cache_control`, the prompt caching setting, on every request. Prompt caching is what bills the repeated prefix at the cache-read rate. Before adopting threads, he should also note that they don't support compaction on demand or most context editing.